**Four mistaken beliefs about the Anthropic PHP SDK, corrected**

**"Any SDK update can move my application to a newer Claude API version."** Every request to the Claude API uses an API version, and in the PHP SDK that version changes with the package's major version. An application adopts a newer API version by upgrading `anthropic-ai/sdk` to a new major release. A minor or patch update within the same major version leaves the API version where it was.

**"If a type annotation changed, the release must be a major one."** The package follows SemVer conventions, under which breaking changes call for a new major version. Its policy does not class improvements to PHPDoc type definitions as breaking. These definitions are non-runtime, so they describe types without affecting how the code executes.

**"Claude on AWS always means a class under `Anthropic\Bedrock`."** That namespace is for Amazon Bedrock. Claude Platform on AWS is its own integration, and PHP code reaches it through `Anthropic\Aws\Client`:

```php
// $workspaceId holds the workspace ID
$client = new Anthropic\Aws\Client(workspaceId: $workspaceId);
```

This client is available in beta. It also needs `aws/aws-sdk-php`, a soft dependency, which is a further package the project installs for this client.

**"`Anthropic\GoogleCloud\Client` is the newer name of the Vertex client."** The two classes serve different offerings, and the SDK supports both. Claude Models on Google Cloud (Google managed) goes through `Anthropic\Vertex\Client`. Claude Models on Google Cloud (Anthropic managed) goes through `Anthropic\GoogleCloud\Client`, which is in beta. The deciding question is which company manages the offering that the application uses.